Technology can support a worker's empowerment as an individual, while community makes a different level of impact possible. That contrast appears in Anthropic's customer case study on the National Domestic Workers Alliance, in a passage about Ask Aya, the AI tool for domestic workers that the alliance built on Claude. The wording is that "there is a level of empowerment that can be achieved individually and supported by technology," but "there is a different level of impact that can be achieved in community." The speaker is Ai-jen Poo, the alliance's co-founder and president.